**An unrelated agent edit is blocked by an old tool name**

Say a Claude Managed Agents (beta) agent has a custom tool called `ant__lookup`, which your application executes, and you want to change something else about the agent. An update that leaves the tool list out isn't accepted, and neither is one that resends `ant__lookup`. Names with the `ant__` prefix must be gone for the update to go through. Renaming the tool, to `db_lookup` for instance, or deleting it both satisfy the rule, provided the update sends the revised list in `tools` (`Tools` in C# and Go).